**Our agent definition for Claude Managed Agents has `"model": "claude-opus-5-6"` as a plain string. I want to run it at high effort, but I see no effort field next to `name` or `system`. Where does it go?**

It goes inside `model`. The agent object in Claude Managed Agents, the persisted configuration created with `POST /v1/agents`, accepts `model` either as a bare ID string or as an object. A bare string has no room for an effort level, so switch to the object form, keep the model ID under `id`, and add `effort` beside it:

```json
{
  "name": "Code reviewer",
  "model": {"id": "claude-opus-5-6", "effort": "high"}
}
```

The agent has no top-level `effort` field. That same `model` object can also hold `speed` and `inference_geo`.